**Q: I'm new to Claude Code permissions. How do I write a rule for which websites Claude can fetch, and does capitalization matter?**

Rules for WebFetch, Claude Code's web fetch tool, take a `domain:` prefix and are compared with the hostname of the requested URL:

```json
{
  "permissions": {
    "allow": ["WebFetch(domain:example.com)"]
  }
}
```

Capitalization makes no difference, because matching is case-insensitive. A trailing `.` is stripped from the rule and from the hostname alike, so `example.com.` and `example.com` count as the same host. You can also use `*` wildcards, as in `WebFetch(domain:*.example.com)`, but check your version first: wildcards in WebFetch rules only match fetches in Claude Code v2.1.172 or later.